REVIEW.md in Anthropic's anthropic-sdk-rust repository includes review rules for async code among its rules for hand-written Rust. A future or stream that is not `Send` is reported as "Important", and so is a lock held across an `.await`. The file also flags blocking work, `std::time::Instant` or `tokio::time` in places where the client's timer or `crate::time` serve.